`openshell-policy-advisor`, a skill in NVIDIA OpenShell's policy advisor guide, places a condition on retrying a request that failed with `policy_denied`. The agent is to "retry only after approval with `policy_reloaded: true`." Submitting a policy proposal is therefore not enough to justify another attempt. The retry is the last step of the skill's procedure, following the proposal and the wait on it.